# Questions and answers: edge cases of bearer-token API keys in Anthropic's SDKs

These answers apply to the SDK releases for Claude API version `2026-10-21`, which send the API key as `Authorization: Bearer <key>` in place of `X-Api-Key`.

**My TypeScript client has no key because a proxy supplies one. What do I declare?**
Put `Authorization: null` in `defaultHeaders`. This is the only form that v1 of `@anthropic-ai/sdk` accepts. The v0 releases also took `"X-Api-Key": null` for the purpose, so older code may need editing.

**My Python proxy setup needs `X-Api-Key`. Will retries have it?**
They will if you use an `auth` function on the HTTP client, because in version 2.0.0 of `anthropic` it runs on each request the client sends, retried ones included:

```python
import httpx2
from anthropic import Anthropic, DefaultHttpxClient


def send_x_api_key(request: httpx2.Request) -> httpx2.Request:
    if request.headers.get("Authorization") == f"Bearer {api_key}":
        del request.headers["Authorization"]
        request.headers["X-Api-Key"] = api_key
    return request


client = Anthropic(api_key=api_key, http_client=DefaultHttpxClient(auth=send_x_api_key))
```

**Does the async Python client need a different function?**
No. Pass the same one to `AsyncAnthropic` as `http_client=DefaultAsyncHttpxClient(auth=send_x_api_key)`.

**Does a Ruby client's key survive a redirect?**
Not when the redirect leads to another origin. The Ruby SDK strips `Authorization` in that case, and the API key now lives in that header, so it is stripped with it.

**The Ruby redirect only goes from `http` to `https` on one host. Is that exempt?**
It isn't. The SDK treats that as a different origin and drops the key.